# Troubleshooting: Test connection fails for Claude Platform on AWS in Claude Desktop

**Applies to:** Claude Desktop on 3P with **Inference provider** set to **Claude Platform on AWS**. The test runs from the in-app configuration window, at **Developer > Configure Third-Party Inference…**.

**HTTP 400.** Check that **Workspace ID** is complete. The ID starts with `wrkspc_` and appears in the AWS Console under **Claude Platform on AWS > Workspaces**.

**HTTP 401.** Two things need checking: that the key is current, and that **Workspace region** is the workspace's own region. Keys for this provider are generated in the AWS Console; keys from the Claude Console don't work with it.

**HTTP 403, or a message that outbound web identity federation is disabled.** Verify that federation is turned on for the AWS account. Verify as well that the IAM principal has the permissions from the required IAM policies.

**HTTP 404 that names the model.** Confirm that the model ID is a Claude API model ID, such as `claude-sonnet-5-5`, and not an Amazon Bedrock ID.

**The host isn't found.** Look at the spelling of the region, which should read like `us-west-2`. The workspace's region sets the address that Claude Desktop calls.

**Network prerequisites.** Apart from these fields, the connection depends on the organization's firewall allowing the inference provider hosts for Claude Platform on AWS. An organization that uses AWS PrivateLink must also have private DNS turned on for the endpoint, which lets Claude Desktop reach the endpoint at the same address.